Whenever a long web search stops partway, the Go code behind a patent-landscape tool adds a user message saying "please keep going" and calls Claude again. Its author suspects that the extra message is the wrong fix.

The Claude Go SDK reports this situation as `anthropic.StopReasonPauseTurn`: a server-side tool, one that the API executes (web search is an example), reached its iteration limit. A manual loop resumes by re-sending the history with the paused assistant message appended and no new user message:

```go
messages = append(messages, resp.ToParam())
if resp.StopReason == anthropic.StopReasonPauseTurn {
    continue
}
```

`continue` returns to `client.Messages.New`, which sends the history as it stands. Once any response has a container, that container's ID must go on every later request. A production loop should also cap consecutive resumes, for example by failing after five.